The prior-auth-review-skill in Anthropic's anthropics/healthcare repository generates different content for each prior authorization outcome during Subskill 2, its Decision & Notification stage. An approval includes an authorization number, validity dates and limitations. A denial includes specific reasons, policy references and appeal rights. A pend includes documentation requests and a submission deadline.